Auth hardening is one of the three main changes in MCP 2026-07-28, the Model Context Protocol spec release of July 28, 2026. It brings MCP authorization into line with production OAuth 2.0 and OIDC deployments. With that alignment, MCP servers connect to enterprise identity systems like Entra or Okta and need no workarounds to do so.